Revealing a tunnel's token on the Claude platform takes a POST request rather than a GET: `POST /v1/tunnels/{tunnel_id}/reveal_token`, which the Tunnels API names Reveal Tunnel Token. Rotating the token also takes a POST, sent to `/v1/tunnels/{tunnel_id}/rotate_token` and named Rotate Tunnel Token. Here `{tunnel_id}` is the placeholder for the tunnel concerned. Each call needs the header `anthropic-beta: mcp-tunnels-2026-06-22`. The Tunnels API is a research preview and can change with no deprecation period.